# Code review: removing a file from a running Claude Managed Agents session

A pull request adds a file to a live Claude Managed Agents (beta) session and later removes it. It uses the Python SDK's session resources API, which adds and removes files after a session has been created. `file` is the result of a Files API upload, and `session` is an existing session.

```python
resource = client.beta.sessions.resources.add(
    session.id,
    type="file",
    file_id=file.id,
)

client.beta.sessions.resources.delete(file.id, session_id=session.id)
```

**Comment 1: the add call is right.** It passes the session ID, `type="file"` and the uploaded file's ID.

**Comment 2: the delete passes the wrong identifier.** Several IDs are involved. `file.id` names the upload. Mounting creates another `file_id` for the session's instance of the file, a copy that does not count against storage limits. The resource also has its own `id`, shaped like `sesrsc_01ABC...`. The endpoint is `DELETE /v1/sessions/{session_id}/resources/{resource_id}`, so it needs the resource ID:

```python
client.beta.sessions.resources.delete(resource.id, session_id=session.id)
```

Note the argument order: the resource ID comes first, and the session ID is a keyword argument.

**Comment 3: the ID can be recovered.** If the cleanup code no longer has `resource`, listing the session's resources through `GET /v1/sessions/{session_id}/resources` returns IDs that work for deletes:

```python
listed = client.beta.sessions.resources.list(session.id)
for entry in listed.data:
    print(entry.id, entry.type)
```

For manual checks, the CLI offers `ant beta:sessions:resources list` and `ant beta:sessions:resources delete`.